**Telling Admin Console controls and pages apart with a screen reader**

Repeated buttons, usage meters, and options in dialogs became distinguishable by ear in the Claude for Government Admin Console once each was announced under a distinct name. Pages became identifiable by a browser title unique to each one. In the setup wizards, changing steps began placing keyboard focus on the heading of the step just reached. These screen reader improvements came with release 2026.08.26.1.